**Works on my laptop, crashes on the server**

*Frustrated deployer:* Same PHP file in both places. Locally my Claude stream prints text, but the server throws `Unknown named parameter $model` on the `createStream` line. Where should I look?

*Answer:* Check which Anthropic PHP SDK version the server has installed. That message is what you get when named arguments such as `model:` are passed to v0.4.0 or earlier. Those releases expected one `$params` array instead, and named-argument streaming requires v0.5.0 or later. Upgrade the package:

```
composer require "anthropic-ai/sdk"
```

Once the server runs v0.5.0+, a call like `$client->messages->createStream(model: 'claude-opus-5-6', maxTokens: 64000, messages: [...])` is the correct form.